**Q: I keep seeing a `.claude/worktrees/` folder mentioned in connection with Claude Code. What lives there?**

That folder is where Claude Code's worktree isolation does its work. Worktree isolation is an isolation mode in which Claude runs in a separate git worktree, and those worktrees are placed under `.claude/worktrees/`. A worktree there is a separate directory with its own copy of the files on its own branch, so the changes Claude makes while isolated stay in that directory. You turn the mode on with the `-w` flag, or for a subagent (a specialized assistant that runs in its own context window) by setting `isolation: worktree` in its config.